One consultancy builds agents for several clients, each in a separate workspace. Today's job is a security review of a ski resort's lift-status agent on Claude Managed Agents (beta), but the engineer's terminal was last configured for a different client. That matters, because `/claude-api managed-agents-secure`, the Claude Code subcommand that compares an agent's settings with the guide "Secure your Managed Agents deployment", reads the agent with the `ant` CLI.

The order of work is therefore fixed. First he sets up the `ant` CLI for the workspace that the ski resort's agent belongs to, following the CLI quickstart. Then, in a current version of Claude Code (`claude update` upgrades it), he runs the subcommand from the bundled `claude-api` skill, adding the agent's ID or supplying it when asked. The check changes nothing and ends in a report.